**Faster resumes and a faster first frame**

Very long sessions that have been compacted became quicker to resume, with the difference showing most through Claude Desktop and the Agent SDK. Interactive startup also got faster, because the Bedrock/Vertex model-upgrade checks, startup telemetry and git reads stopped running ahead of the first frame. Both speed improvements shipped in version 2.1.281 of Claude Code.